**Worked example: one edit, two requests, two bills**

An application on the Claude Messages API talks to Claude Fable 5.1, whose `thinking` blocks carry signatures bound to the preceding conversation. Suppose the application trims a tool result at `messages.2`, then replays thinking blocks at `messages.5.content.0` and `messages.7.content.0`. Both requests below carry the beta header `thinking-binding-controls-2026-08-01`.

**Request A leaves `prefix_mismatch_behavior` unset and gets no error.** The response reports:

```json
"input_transformations": [
  {"type": "thinking_mismatch_allowed", "path": "messages.5.content.0", "reason": "prefix_binding_mismatch"},
  {"type": "thinking_mismatch_allowed", "path": "messages.7.content.0", "reason": "prefix_binding_mismatch"}
]
```

Each block after the edit has its own entry, and for this type the reason is always `prefix_binding_mismatch`. The blocks failed the check yet were passed to the model as they were, so they were billed.

**Request B sets the field:**

```json
"thinking": {"type": "adaptive", "block_binding": {"prefix_mismatch_behavior": "drop_block"}}
```

The entries now have the type `thinking_dropped`, for example `{"type": "thinking_dropped", "path": "messages.7.content.0", "reason": "prefix_binding_mismatch"}`. The blocks were removed, and each `path` still refers to positions in the array as sent. Removed blocks are not billed, and that holds for every `reason`.

**If B had returned A's entries,** something would be wrong in transit. A request that sets `prefix_mismatch_behavior` never receives `thinking_mismatch_allowed`, so such an entry indicates the field was stripped before reaching the API. The replay script `drop_block_probe.py`, which always sets the field, marks that turn as not evaluated and the run as inconclusive.